**The `+botname` argument**

`+botname` is an argument for Claude Code's `/ship` and `/steward` commands. Replace `botname` with a bot's name, and Claude also reads that bot's comments on the pull request.

```text
/steward +my-lint-bot
```

Add only bots that you trust, because comments can lead Claude to run commands and push. Filtering comments by author isn't a security boundary.